A user may know a US provider's name, organization, city, state, ZIP code or specialty without knowing the provider's National Provider Identifier (NPI). Claude can combine those details, including first/last name and specialty/taxonomy descriptions, in a single query, with support for wildcards and name alias expansion. The tool for this kind of provider discovery is `npi_search`, part of the NPI Registry connector.